**If I only name a sector, how does the S&P Global funding-digest skill decide which companies to look at?**

It builds a company universe, the list of companies to query, for each sector. The funding-digest skill in the anthropics/financial-services repository lays out four steps:

1. Seed companies from domain knowledge, using `references/sector-seeds.md`.
2. Pre-validate all the seeds immediately with `get_info_from_identifiers`.
3. Expand through competitors with `get_competitors_from_identifiers`.
4. Validate the expanded universe by calling `get_info_from_identifiers` again on the new competitors.

Validation therefore happens twice, once for the starting names and once for the names that the expansion adds.